**Q: Am I right that the state in the Claude API's Compliance Settings has just two variants, one for on and one for off?**

Yes. The Claude API defines `ComplianceSettingsState` as a union of two object types, and the `type` field distinguishes them. `ComplianceSettingsStateEnabled` is an object with `type: "enabled"`, and that field's default is `enabled`. `ComplianceSettingsStateDisabled` is an object with `type: "disabled"`, and there the default is `disabled`.

The enabled variant looks like this:

```json
{"type": "enabled"}
```

The disabled variant looks like this:

```json
{"type": "disabled"}
```

Each default belongs to the `type` field of its own variant, so the enabled object defaults to `enabled` and the disabled object defaults to `disabled`.